**Q: Several of our old sessions show `terminated`. Should I count those as successes or as crashes?**

The status alone supports neither count. A Claude Managed Agents (beta) session reaches `terminated` for one of two reasons: it hit an unrecoverable error, or it was archived. If someone on your team archives old sessions, those will show `terminated` without any failure having occurred.

Success looks different. When a session completes its work, it goes `idle`, and completion never moves it to `terminated`. Be careful with the reverse inference too: `idle` also covers an agent waiting for a user message or a tool confirmation, and a session whose workflow run is still open. Transient errors have their own status, `rescheduling`, during which the retry is automatic.